Benefits eligibility on COBOL, permitting on aging .NET, and tax and DMV systems whose original authors have retired are the inherited systems that Anthropic cites when it describes the engineering problem in state and local agencies. In Anthropic's view, these agencies have plenty of engineering work to do. What they lack is engineers who understand the systems handed down to them. Anthropic makes this case in its description of the on-demand webinar "Claude Code for State and Local Governments," a session about its agentic coding tool, Claude Code.